**Picking up a session after the spending cap is raised**

Halfway through drafting a grant report in Claude Desktop, Amara was stopped because she had used up the monthly budget her nonprofit sets on its LLM gateway. Her manager has now raised the amount. Amara is about to copy her notes into a fresh session, assuming the old one is finished, and she wonders whether the app is still resending the failed request.

Neither is the case if the gateway blocked her with HTTP `402`, the status meant for stopping a Claude Desktop user at a spend limit. Claude Desktop doesn't retry a `402`, so no repeated attempts are under way. Once the gateway accepts requests again, her next message in the same session goes through. She can stay where she is and send the message again.